Scanning a wide grid of supplier agreements, a junior lawyer wants to see the clause behind an answer without cluttering the sheet, and to spot the doubtful cells quickly. The spreadsheet written by the `/tabular-review` skill of the corporate-legal plugin (repository anthropics/claude-for-legal) is laid out for both needs. Each data column is paired with a hidden source column that holds the supporting quote and its location in the document. Hovering over a visible cell shows the quote, through cell comments in Excel or notes in Google Sheets. Color shows each cell's state. White means `answered`. Yellow marks `unclear` (present but hard to classify) or `needs_review` (a human must decide). Gray marks `not_present`, meaning the document was read and the clause is not there.